**Q: Our ops bot can do about 1,200 different things, but a typical request touches two or three. Must Claude read every definition each time?**

No. The tool search tool on Claude Platform, a stable feature available on Claude 4.5 and later models, was built for catalogs of hundreds or thousands of tools. Claude starts without the bulk of your definitions in its context window. When a request calls for a capability, Claude searches the catalog and pulls in only the definitions it needs. The search covers four kinds of text: each tool's name, its description, the names of its arguments and the descriptions of those arguments. You still send all 1,200 definitions in the request's `tools` array, with the on-demand ones marked `defer_loading: true`.